**Cheaper on 15 of 15 hotels, typically by 20%**

Fifteen well-known hotels in Paris and New York, priced for identical dates and guests with taxes included, came out cheaper in every case than on a major booking site, with a typical saving of 20%. That result is a claim by LetsFG about its most recent check, published in the listing for its Claude marketplace plugin, which finds and books hotels and flights. It describes that one sample of hotels in two cities.